**Q: I run a small business, and "research" sounds academic to me. Would Claude's research feature do anything practical for my workday?**

Yes. Claude's research feature gathers information from the web and your integrations and synthesizes it into in-depth reports, and several of its uses are ordinary business tasks. It can compare business competitors. It can update outdated internal documents with info from the web. It can also help you prioritize or action items from your calendar and email.

Those are examples, and research can do more. It works best for comprehensive information gathering that needs five or more tool calls, such as searches, over 1-3 minutes. For a quick fact like the weather, use Claude's web search.